Code that defines tools with `tool()` and builds a server with `createSdkMcpServer({ name, tools })` passes the same arguments after the Claude Agent SDK for TypeScript switches its peer dependency from MCP SDK v1 to v2. The part that changes is the server object, which turns into a v2 server of a different type in that release. Release 0.3.340 flagged this by deprecating the v1 server exposed at `createSdkMcpServer().instance`.